Rafael, new to a consultancy's integrations team, opens the `skills/` folder of the Zoom Plugin and finds it crowded. Some folders are named after tasks and others after particular Zoom products. He wonders whether he should read the product folders first.

The plugin's `AGENTS.md`, in the anthropics/knowledge-work-plugins repository, settles the order: "Workflow skills are the front door; product-specific folders under `skills/` are supporting references." Workflow skills are the task-oriented ones, such as `skills/start/SKILL.md`, `skills/setup-zoom-oauth/SKILL.md` and `skills/debug-zoom/SKILL.md`. Rafael should enter through the one that matches his task, or through `start`, the default router, when he is unsure. The product folders supply deep product-specific reference material behind those workflows. The README says the Zoom Plugin routes into the right references without requiring the whole doc tree to be read first.